Claude Mythos 5 came out on June 9, 2026, billed by Anthropic as the most capable model for cybersecurity and biology research. Using it requires verification through one of Anthropic's verification programs. The title of current Mythos model has since passed to Claude Mythos 5.2, and Anthropic provides a migration guide that explains what changes when moving from Mythos 5 to Mythos 5.2.